**We finished moving members to custom roles. What should I test?**

*Claude Enterprise, migration done, nobody has complained yet. What's worth checking before I call it finished?*

Test both sides of each feature you control, then the edge cases. For the restricted state, log in as (or ask) a member who should not have a feature such as Cowork; they should see it greyed out with "Contact your admin to request access to this feature." For the granted state, confirm that a member who should have the feature sees it working normally. After that, check three edge cases in your Claude Enterprise organization:

- members who belong to multiple groups
- members with no group
- new members joining via SSO